`block.type` identifies what kind of content block an item is in a Claude API reply read through the Anthropic Python SDK. The check matters because `client.messages.create` returns `response.content` as a list of mixed objects, including `TextBlock`, `ThinkingBlock`, `ToolUseBlock` and others. Accessing `.text` on every item without looking at the type is a mistake. Compare `type` with `"text"` first, and read `.text` only on the blocks that match:

```python
for block in response.content:
    if block.type == "text":
        print(block.text)
```